While adding cost logging to a homebrewing advisor, a developer wants to predict which turns of a chat are stored fresh and which are reused. The app calls the Claude Messages API with automatic caching, a top-level `cache_control` field that puts the cache breakpoint on each request's last cacheable block.

Number the turns User(1), Asst(1) and so on, after the System prompt.

- Request 1 holds System, User(1), Asst(1) and User(2). Everything is written to cache.
- Request 2 ends at User(3). System through User(2) is read from cache, and Asst(2) plus User(3) are written.
- Request 3 ends at User(4). System through User(3) is read, and Asst(3) plus User(4) are written.

Each later request writes only the latest reply and question. By default the cache has a 5-minute lifetime, refreshed on each use. Amazon Bedrock (`bedrock-runtime`) does not support the automatic mode.